**My Claude Code session keeps missing the prompt cache and I can't tell why. I also assumed that changing effort on Fable 5.1 mid-session wipes the cache. Is that the cause?**

Changing effort should not be the cause on Claude Code 2.1.260. That version improved `/effort` on Claude Fable 5.1 so that switching the effort level partway through a session no longer invalidates the prompt cache.

To find the real reason, run `/cost` or look at the `prompt_cache` field of the status line. Version 2.1.260 added a likely cause for cache misses to both places. Examples of the causes it can report include changed tool definitions, a changed system prompt, and a session left idle past the cache's TTL (time to live).